A significance tag on a litigation timeline can be miscalled, and an updated timeline differs from the version before it. Both points are put in front of the user: the 🔴 entries (events tagged as most significant under the matter theory) are offered for a scan before anything is finalized, and when an earlier chronology exists for the matter, a diff summary is presented and the version number goes up. These steps come at the end of the `/chronology` skill in litigation-legal, a plugin in Anthropic's anthropics/claude-for-legal GitHub repository.